Zoom Server-to-Server (S2S) OAuth is the flow for backend automation on your own Zoom account. The OAuth guide in the Zoom plugin, a partner-built Claude plugin in anthropics/knowledge-work-plugins, says to use it when account-wide API access is wanted and no end-user interaction is needed. It requires three credentials: an Account ID, a Client ID and a Client Secret.